Some observability platforms can recognize OpenTelemetry spans from the Claude API and the Anthropic SDK with no additional configuration. Spans are the individual steps of a trace, like a tool use or a model request. Recognition of this kind depends on one condition: the platform has to support the GenAI semantic conventions, which are where the API and the SDK take their span attributes from.